**Applying `message_delta` fields**

A `message_delta` field is applied by the Claude SDKs' stream accumulators only when it is present. An omitted key keeps the earlier value. A present key replaces the earlier value, even when the new one is an empty list. A `null` usage counter counts as omitted. Anthropic states this among the rules that the SDKs share, in the CLAUDE.md of the anthropic-sdk-rust repository.